A QA engineer, Lena, has to test whether a Model Context Protocol (MCP) client reuses its tool list sensibly. She needs a timeline with clear expected results: when should the client stay quiet, and when should it call the server again?

The worked example in MCP proposal SEP-2549 (created 2026-04-09, Final) makes a ready test. The client calls `tools/list` and the server answers with `ttlMs`, a freshness lifetime in milliseconds:

```
{ tools: [...], ttlMs: 300000 }
```

That value is 5 minutes, so the client caches the response as fresh for that long. When it needs the list 2 minutes later, it uses the cached copy and sends nothing. Three minutes after that, the lifetime has expired; the client needs the list, finds the cache stale, and calls `tools/list` again. Lena checks her assertions against the current MCP specification, as SEP-2549 only records the design as accepted.